**Our two services use `@anthropic-ai/sdk` on either side of 0.121.0. How does the Claude tool runner differ between them?**

Release 0.121.0 is a behavior boundary for the beta TypeScript tool runner, `client.beta.messages.toolRunner`, in two respects. Releases before it execute a turn's tools even when the turn stopped badly: with `max_tokens` plus a `tool_use` block, with `refusal`, or with `schema_enforcement_failed`. From 0.121.0 on, the runner resumes a turn that stopped with `pause_turn` by itself.

The guard against running such tools is to read `stop_reason` after every streamed turn:

```typescript
const message = await messageStream.finalMessage();
if (message.stop_reason === "refusal") break;
```

Add the remaining checks beside it. Stop when the turn carries a `tool_use` block and `stop_reason` is anything other than `tool_use` or `pause_turn`, and stop on `schema_enforcement_failed`. All of this happens inside the outer loop, before the runner executes the tools.